Before your system can label claude.ai projects with codes through the Admin API, someone has to define the category that those codes belong to. That person is an organization owner, who opens **Organization settings** in claude.ai and uses the tags page at https://claude.ai/admin-settings/tags. The category created there, for example `cost_code`, is the tag key, a prerequisite for Claude Enterprise project tags, which are in beta.